**Where do I set up a recurring task in Claude? I described one and never got a button to schedule it.**

The usual path for Claude's scheduled tasks has three steps: describe the task and how often it should run, review what Claude proposes, and click Schedule. For example, you might describe call briefs that run on weekday mornings.

If Claude doesn't propose a schedule, as in your case, open Scheduled, click New task, then click Create with Claude. After you create the task, open it and check its approval mode. Scheduled tasks have their own mode, and a new one may be set to act without asking you first.